**Helm accepted my values with no complaints after I appended a new `server:` block for the mail settings. That means my self-hosted Claude Managed Agents config is valid, right?**

A clean run proves nothing in this case. When two blocks have the same name, Helm keeps only the last one and shows no error, so your earlier `server` block is dropped silently. On Kubernetes, the email settings for self-hosted Claude Managed Agents belong under `config` in the `server` block you already have:

```yaml
server:
  # existing server values stay here
  config:
    mail:
      host: smtp.example.com
      from: cma-server@example.com
      recipients:
        - alerts@example.com
      username: mailer
    console:
      url: https://cma.example.com
```

Merge the settings into that block and remove the second one. If `config` already contains `console`, add `url` there.